**A tool that a strict allowlist must name**

A list passed to the `tools` option of the TypeScript Claude Agent SDK works as a strict allowlist of built-in tools, so `tools: ['Bash', 'Read', 'Edit']` leaves out anything it does not name. That mattered for a tool first supported in release 0.1.71. For apps setting `tools`, enabling it meant adding one more string to the array, `'AskUserQuestion'`, the name of the AskUserQuestion tool.